**Q: I don't have a written content policy yet. Is there a general-purpose starter set of rules I could hand to Claude and adjust later?**

The Claude Cookbook recipe "Building a moderation filter with Claude" (published March 3, 2024) includes a general example, written as a Python string that gets inserted into the moderation prompt:

```python
example_guidelines = """BLOCK CATEGORY:
- Promoting violence, illegal activities, or hate speech
- Explicit sexual content
- Harmful misinformation or conspiracy theories
ALLOW CATEGORY:
- Most other content is allowed, as long as it is not explicitly disallowed
"""
```

Three kinds of content land in BLOCK: promotion of violence, illegal activities or hate speech; explicit sexual content; and harmful misinformation or conspiracy theories. The ALLOW side is a single broad line, which permits most other content provided it is not explicitly disallowed. You can edit either list as your policy takes shape.